### `skills.totalSkills` and `skills.includedSkills` (TypeScript Agent SDK)

`totalSkills` and `includedSkills` are two numbers inside the optional `skills` object of the response that `getContextUsage()` returns in the TypeScript Agent SDK. Comparing `skills.totalSkills` with `skills.includedSkills` shows whether every skill that was discovered made it into the skill listing that Claude Code sends.

```typescript
// q is the Query object that query() returned
const usage = await q.getContextUsage();
if (usage.skills) {
  console.log(usage.skills.totalSkills, usage.skills.includedSkills);
}
```